Lucia's team wants to compare two Claude models on a web-research benchmark. To keep the configuration short, her script uses one model variable everywhere, so each model ends up judging its own answers. She now has two scores and is about to put them side by side in a report.

Those numbers cannot be compared. Grading with the model under test makes scores incomparable across models, since the judge changes along with the contestant. The grader model should be held fixed regardless of which model is being tested.

The Claude Cookbook's agentic search harness for the Messages API keeps two separate constants in Python:

```python
MODEL = "claude-sonnet-5-5"
GRADER_MODEL = "claude-opus-4-6"
```

`MODEL` answers the questions, and `GRADER_MODEL` is passed to the grading call. For her comparison, Lucia changes `MODEL` between runs and leaves `GRADER_MODEL` at `claude-opus-4-6`.